The SDK browser toolset class, currently in beta, is where Python and TypeScript projects should begin with the Claude API's browser use tool, which lets Claude drive a browser that the application runs. The SDK's tool runner, also in beta, can drive this class. Developers who don't use the class handle the tool calls manually: they execute each `tool_use` block in order and return a matching `tool_result` for every call.